**Expected monthly spend** in the **Request higher limits** form for Claude Models on Google Cloud (Anthropic managed) accepts a whole number of US dollars, such as 12000. Like the form's other numbers, it can be a rough estimate. The field **What are you building, and why do you need higher limits?** takes the explanation: the use case, the reason for the request, separate token numbers for any model that differs from the rest, and a request for a higher monthly spend cap if one is needed.